Claude Data is the name Anthropic gave to Claude Dashboards when the product became generally available. The change was announced in the Claude changelog, which explained the new name by saying that the product "covers more than dashboards." One example of that wider scope is that Claude can help draft data stories or narrated videos from a user's metrics. The changelog entry lists Claude Data under the Artifacts feature of Claude.